A cache breakpoint is the first of two things to look for when prompt caching appears not to work in a loop that calls the Claude API: confirm from the code whether one is set. The second is whether the earlier content stays untouched between calls. Read the loop for anything that edits, trims or reorders earlier messages, `system` or `tools`. If no such code exists, report that; if it does, report where it is.